**How precise is the location that a Claude-made iOS widget gets, and who sees it?**

By default, a custom Home Screen widget in Claude for iOS gets your location rounded to about one kilometer. If it needs your precise position, turn on Exact location on the widget's page. As for where it goes, a widget that uses your location can send it to Claude and to the sites you allowed, and it can do so even while the Claude app is closed. The widget waits for you to tap "Allow" before using location. The feature is in beta on Pro, Max, and Ultra plans.